**I exported `ANTHROPIC_PROFILE=admin`, so that takes priority over the old `ANTHROPIC_API_KEY` still in my shell, doesn't it?**

It doesn't. The Anthropic Terraform provider uses the environment variables `ANTHROPIC_API_KEY` and `ANTHROPIC_AUTH_TOKEN` first, ahead of a profile. For that reason its README says to unset both whenever you authenticate with a profile:

```sh
unset ANTHROPIC_API_KEY ANTHROPIC_AUTH_TOKEN
export ANTHROPIC_PROFILE=admin
```

The README describes two profile-based setups: a workload identity federation profile with the `org:admin` scope in a pipeline, and a terminal login made with `ant auth login --profile admin --scope org:admin`. Clear the two variables in either case before running Terraform.